# Briefing: Zoom Tiers and Subscription Caps to Confirm Before Designing an App

**Basis.** The figures and rules here are those given by the REST API rate-limits reference in the Zoom plugin, a partner-built Claude plugin in Anthropic's knowledge-work-plugins repository that helps plan, build and debug Zoom integrations.

**Who counts as Business+.** Zoom's rate limits vary by account type, with Free, Pro and Business+ as the tiers. Business+ is a grouping of four kinds of account: Business, Education, Enterprise and Partners.

**Where Video SDK accounts land.** A Video SDK account takes its tier from its plan. Two plans use Pro limits: Pay As You Go, which is deprecated, and Annual Prepay Monthly Usage. Every other Video SDK plan uses Business+ limits.

**Event subscriptions.** Four rules apply to an application that subscribes to Zoom events:

- Each application is capped at 10 event subscriptions.
- A subscription has no limit on the number of events it includes.
- The event subscription API is rated Heavy among Zoom's rate-limit categories.
- Over WebSocket, only 1 subscription connection can exist at a time, and a new connection closes the earlier one.

**How the two topics meet.** Because the event subscription API is Heavy, the account's tier matters for it. In the main REST API, the Heavy category allows 10 requests per second on Pro and 40 per second on Business+. The daily limit, which Heavy shares with Resource-Intensive APIs, is 30,000 on Pro and 60,000 on Business+. An Education account therefore falls under the Business+ figures, and a Video SDK account on Annual Prepay Monthly Usage falls under the Pro figures.